**Q: Am I right that I don't have to restate my bar jurisdiction every time I run a session in the claude-for-legal law-student plugin?**

Yes, the `session` skill is written to pick that up from your saved configuration. After it parses the subject and the number of questions, it loads this file:

```
~/.claude/plugins/config/claude-for-legal/law-student/CLAUDE.md
```

From that file the skill takes three things about the student: the jurisdiction, the exam format and the weak subjects. The arguments that you type for `/law-student:session` cover only the subject, the question count and an optional method flag, while those personal details come from `CLAUDE.md`.